**I can't find a `SessionID` field on `BetaFileListParams`. Does the Go SDK not support listing files for a single Managed Agents session?**

It does, under a different name. The field on `anthropic.BetaFileListParams` is `ScopeID`, and setting it to `anthropic.String(session.ID)` limits the listing to that one Claude Managed Agents session.

The same struct also carries the managed-agents beta, through its `Betas` slice and the constant `anthropic.AnthropicBetaManagedAgents2026_04_01`. Set both fields together when you build the request in the Anthropic Go SDK:

```go
files := client.Beta.Files.ListAutoPaging(ctx, anthropic.BetaFileListParams{
    ScopeID: anthropic.String(session.ID),
    Betas:   []anthropic.AnthropicBeta{anthropic.AnthropicBetaManagedAgents2026_04_01},
})
```

Here `files` is an iterator over the files scoped to the session whose ID you passed.